**Q: I'm building a transcription bot for Zoom, and my guess is it should join with video off but audio left on. Does the Zoom plugin's Linux example do it that way?**

It does. In the join code of the Linux Meeting SDK bot guide, found in the partner-built Zoom plugin in `anthropics/knowledge-work-plugins`, both flags are set on the `JoinParam4WithoutLogin` struct that carries the join details. `isVideoOff` is true because bots typically don't send video. `isAudioOff` is false because the bot needs audio for transcription. Both flags are phrased as "off" switches, so false is what keeps audio enabled.

```cpp
JoinParam4WithoutLogin& param = joinParam.param.withoutloginuserJoin;
param.isVideoOff = true;   // Bots typically don't send video
param.isAudioOff = false;  // Need audio for transcription
```